"How much of this has to be rewritten?" asks an engineer on a chess-coaching app. Her code already asks the Claude API to summarize the whole conversation and swaps the history for the result. Players now want the analysis of their latest moves preserved untouched.

Only two edits turn that on-demand compaction loop into keep-tail compaction (beta, header `compact-2026-09-04`, on supported models such as `claude-sonnet-5-5`), which summarizes older turns and keeps recent ones word for word.

1. The compaction request carries the older messages instead of the whole history.
2. The new history is the returned message followed by the kept turns, instead of the returned message alone.

The rest of her code stays. The `stop_reason` check for `"compaction"` is the same, every request after the history swap is the same, and the rules for continuing from the summary apply unchanged.